The optional parameters of Claude's `web_search` tool in the Messages API sit next to `type` and `"name": "web_search"`:

- `max_uses` caps the number of searches.
- `allowed_domains` or `blocked_domains` controls which domains results come from; a request may use one of them, not both.
- `user_location` localizes results.
- `allowed_callers` selects direct calls or calls from code execution, and every tool version accepts it.
- `response_inclusion` controls how search result blocks appear in the response, and only `web_search_20260318` and later versions accept it.